A property management company tracks connector approvals in its Claude Enterprise organization by counting `admin_connector_request_resolved` activities in the Activity Feed, the Compliance API's record of events. An owner approved a request in claude.ai this morning, and the tracker missed it.

An owner approves a request by adding the connector in claude.ai, and that normally records only one activity: `mcp_server_created`. The tracker has to watch this activity too. The feed records `mcp_server_created` in two cases: when an owner adds a connector in claude.ai, and when a key's approval adds the connector. The key is an Enterprise Admin API key using the Connectors API, which is in beta and isn't available with HIPAA readiness enabled.

A key's approval also records `admin_connector_request_resolved` with `decision` set to `approved`, so the tracker should avoid counting it twice. Reading the feed requires `read:compliance_activities` or `read:org_audit`.